**Q: What's the smallest Go call that sends Claude a question?**

Use `client.Messages.New` in the Anthropic Go SDK. It takes a context and an `anthropic.MessageNewParams` value, and returns a response and an error:

```go
client := anthropic.NewClient()

response, err := client.Messages.New(context.Background(), anthropic.MessageNewParams{
    Model:     "claude-opus-5-6",
    MaxTokens: 16000,
    Messages: []anthropic.MessageParam{
        anthropic.NewUserMessage(anthropic.NewTextBlock("What is the capital of France?")),
    },
})
if err != nil {
    log.Fatal(err)
}
```

This request sets three fields: `Model` picks Claude Opus 5.6, `MaxTokens` is 16000, and `Messages` is a slice holding one user message. That message is built by wrapping the question in `anthropic.NewTextBlock` and passing it to `anthropic.NewUserMessage`. Check `err` before you read anything from `response`.